**Trace walkthrough: five turns, three models, no errors**

A research assistant on the Claude API picks a model for each turn. It resends the full conversation every time, including thinking blocks, the blocks that hold a model's reasoning. The table follows one conversation.

| Turn | Model | What happens to earlier reasoning |
| --- | --- | --- |
| 1 | Claude Fable 5.1 | None exists yet. |
| 2 | Claude Fable 5.2 | The reasoning from turn 1 is kept. |
| 3 | Claude Opus 5.6 | Claude Fable 5.2's reasoning from turn 2 is kept. |
| 4 | Claude Fable 5.2 | Claude Opus 5.6's reasoning from turn 3 is dropped. |
| 5 | Claude Fable 5.1 | The reasoning that Claude Fable 5.2 added is dropped. |

Turns 2 and 5 show a one-way relationship: Claude Fable 5.1 can't read Claude Fable 5.2's thinking blocks, although reasoning survives the move forward. Turns 3 and 4 show another, and the same pattern holds if Claude Mythos 5.2 replaces Claude Fable 5.2.

Turn 3 is the special case. Apart from a switch between Claude Fable 5.2 and Claude Mythos 5.2, Claude Opus 5.6 is the only destination that keeps their reasoning. On any other model the API drops it, including on retries that go to Claude Fable 5.2's permitted fallback targets.

All five requests succeed. The client should not prune anything itself: the API removes the blocks that the current model can't read and doesn't bill them. To see the drops, send the `thinking-binding-controls-2026-08-01` beta header, and the response lists each dropped block in its top-level `input_transformations` array.